# Checklist: an MCP tunnel setup rerun through Argo CD

Use this list when a step or fix tells you to run setup again for a Claude Enterprise MCP tunnel that Argo CD deploys. CA stands for certificate authority.

## Before the sync

- [ ] **Look at the tunnel's page in claude.ai.** It is a research preview tunnel if you see a **Beta** badge or **Beta token**, or if the **Connect tokens** section is absent. In that case, continue only on release 3.0.0 or later. Earlier releases call for the upgrade from research preview or a conversation with your Anthropic account team.
- [ ] **Confirm the install name.** Commands use `mcp-tunnel`, and an install with another name uses that name in each step and command.
- [ ] **Know the fallback.** Where Argo CD has no instructions of its own, follow the Helm ones, as `kubectl apply` and Kustomize installs do. Unless a step says otherwise, Helm commands use `values.yaml`. (Docker Compose has its own default: commands run in the deployment directory.)
- [ ] **Leave the `mcp-tunnel` Secret in place.** It can hold a CA already on the tunnel, which setup keeps.

## The sync

- [ ] Turn setup on:

  ```yaml
  setup.skip: false
  ```

- [ ] Start a full sync. If a sync has already failed, start this one the way the fix for an Argo CD sync that fails at setup describes.
- [ ] If you use your own CA, set `setup.skip` back to `true`.

## After setup passes

- [ ] Finish the install or procedure that setup interrupted, if there was one.
- [ ] If nothing was interrupted, check whether to switch to a CA that setup added.